A tooling administrator already maintains lists of approved and rejected integrations for Claude Code. Lately, colleagues have been adding their own MCP servers, which connect Claude to external tools, directly to the Claude Desktop app, and he wants a say in how far his lists reach for those.

The managed setting `desktopMcpServersListScope` is the control for this. It chooses where the organization's managed `allowedMcpServers` and `deniedMcpServers` lists apply to the MCP servers that users add to the desktop app.

On a Team or Enterprise plan, he can set the key in the organization's managed settings file or push it remotely through the admin console. It requires Claude Desktop v6.28899.2 or later, so he should confirm that colleagues' installations are at least that recent before relying on it.